**Q: I figured Anthropic Interviewer results only ever come out as overall statistics. Could something I personally said be published?**

It could, in de-identified form. For Anthropic Interviewer sessions completed on or after March 23, 2026, two kinds of publication are possible. First, Anthropic may publish and share research summaries that are aggregated or de-identified. Second, it may publish and share your own responses after de-identifying them, consistent with the choices you make during a session, where applicable. So the output of this research survey tool, which runs on Claude Free, Pro and Max, is not limited to pooled numbers. Pay attention to any choices presented while you are being interviewed, because sharing of your de-identified responses follows them where they apply.